**Q: I'm new to Claude Code mods and want to save some data when the session closes. How long does my `session.end` hook have?**

Not long by default. All `session.end` hooks together get as long as the SessionEnd hook budget, which is 1.5 seconds unless you change it. The allowance is shared, so it covers every `session.end` hook combined and not each hook separately.

The clock starts when your settings `SessionEnd` hooks finish. Those are the hooks configured in settings, as distinct from the `session.end` hooks a mod registers in its hooks module. Claude Code skips a hook that exceeds a time limit, so keep the save short, or change the SessionEnd hook budget if 1.5 seconds isn't enough.